**What a thinking signature binds, and the two checks it feeds**

Preserved thinking on the Claude API means that `thinking` blocks from earlier assistant turns are sent back in later requests, so that the model can use its earlier reasoning. Each block carries a `signature`, which records three things: the model that produced the block, the conversation record, and the previous thinking block.

When a block is replayed, the API runs two checks in a fixed order:

1. **The model check.** The API asks whether the model now reading the block can read blocks from the model that produced it. The permitted readers are limited to the producing model itself and a fixed set of other models.
2. **The prefix check.** Only after the model check does the API ask whether the conversation before the block is unchanged.

In an application that uses one model from start to finish, the reader is always the producer, so the prefix check is the one that matters. The model check becomes relevant once a harness (the client code that manages the conversation) routes a single conversation to more than one model. Three common designs do this: sending easy turns to a cheaper model, falling back to another model when the primary is unavailable, and upgrading from the model that the conversation started on. In each design the model check shares the response with the prefix check, so one response can reflect the outcome of either.

The two questions are different. The model check compares the producing model with the reading model. The prefix check compares the history in the current request with the conversation record in the signature.